Some edits need a back-and-forth of two turns and a person's sign-off, and an overnight run with nobody watching can supply neither. Changing the plant's profile is one such edit. For that reason the `morning-plant-pulse` chain, which builds the morning production report in Anthropic's Claude for Manufacturing plugin, leaves the `## Plant context` block untouched on every run.